A tech lead maintaining an open-source compiler wants contributors who use Claude Code to share per-model tuning by default, and asks where such options can live and what they cover.

The key is `modelSettings`. It is unset by default and can go in any settings file: user (`~/.claude/settings.json`), project (`.claude/settings.json`), local (`.claude/settings.local.json`) or managed. It maps a model name to an object with any of three fields:

- `effortLevel`: `"low"`, `"medium"`, `"high"` or `"xhigh"`
- `maxEffortLevel`: the highest effort level the model may run at
- `autoCompactWindow`: a token count of `100000` or more, or `"auto"` (Claude Code v2.1.288 or later)

For the shared setup he uses the project file:

```json
{
  "modelSettings": {
    "claude-opus-5-5": {
      "effortLevel": "medium",
      "autoCompactWindow": "auto"
    }
  }
}
```